Some traffic to online storefronts will eventually come from agents that shop for users, and businesses will be able to expose tools to them safely through the provenance, staging, and approval rules that already bound their own agent. Nearer term, voice and proactive action, such as responding to a fare drop unprompted, amount to presentation-layer work once evals and tools exist. These are predictions by Ali Shazal and Matthew Koen, who argue in Anthropic's September 2026 "A guide to the anatomy of effective commerce agents" that the design will outlive the chat panel.